**Redeployed, reactivated, still `already_registered`. Now what?**

*Amazon S3 bucket, Admin API. I confirmed the setup file is the one for this bucket. Can I rename things and reuse the key and roles?*

Don't reuse them. For Amazon S3 External Storage in Enterprise Frontier Safeguards (beta), once you've confirmed the setup file and a second activate call still fails the `already_registered` check, move to a new bucket name, give it its own key and its own roles, and register that new bucket.

The same route applies when no other Anthropic organization has ever used your AWS account: go straight to a new name with a dedicated key and roles. Should the new bucket fail in the same way, tell your Anthropic account team.